A developer building a warehouse inventory assistant wants to know when staff will see an approval prompt. The assistant's main agent delegates stock adjustments to helper agents, and she assumed prompts appear only if she demands approval for everything.

In a Claude Managed Agents multiagent session (beta, header `managed-agents-2026-04-01`), two situations make a subagent's tool call wait for your client's permission. The first is the `always_ask` permission policy. The second is the `auto` policy when the server reaches no determination about the call. So an `auto` setup still needs code that handles approvals.

In both cases the request is cross-posted to the primary thread, the session-level event stream, with `session_thread_id` identifying the helper's thread. Her client answers by posting a `user.tool_confirmation` event carrying the call's `tool_use_id`, and the server routes it to the right thread.